# Three Roles Compared: Who Does What with the Payhawk Plugin for Claude

The Payhawk plugin for Claude, a spend management plugin in the Claude marketplace, describes its features for three groups of users. Their tasks differ in whether they start, decide on or reconcile spending.

**Employees start the process.** In conversation with Claude, they can submit expenses and reimbursements and log mileage. Receipts can be snapped in and left to match automatically. On the card side, an employee can look up balances and limits or ask for a new card. Employees can also follow where a payment or an approval currently stands.

**Managers and approvers decide.** They get a view of everything that is waiting on them. An expense can be reviewed together with its documents and its policy context, then approved or returned, all without leaving Claude.

**Finance teams reconcile and analyze.** At month end, the plugin helps them find close blockers, meaning the things that keep the month from closing. It also surfaces items that are uncoded or unexported, exports that failed and documents that are missing. Finance staff can review expenses and recode them.

Finance teams have one further kind of request: analytical questions about spend by team, trends or anomalies. Payhawk's insights engine answers these server-side, meaning on Payhawk's side of the connection.

In short, an employee follows the status of a submitted item, an approver works through a queue of waiting items, and finance looks across the month's items for what is still unresolved.